**I'd prefer not to guess numbers. Can I try out scroll speeds live in Claude Code?**

Run `/scroll-speed`. The command opens a dialog for tuning wheel speed in Claude Code's fullscreen rendering (a research preview), and scrolling while it's open lets you feel each change right away.

The `←` and `→` keys change the speed, `r` returns it to the auto-detected default, and `Enter` saves your choice. Values move in whole numbers with a ceiling of 10. Terminals that support finer control also get quarter steps, going as low as 0.25. If you work in the JetBrains IDE terminal, you won't have this option, since `/scroll-speed` isn't available there.